**Porting notes: moving an advisor-enabled service between SDKs**

A service built on the Claude Messages API uses the beta advisor tool (header `advisor-tool-2026-03-01`), which lets its executor model consult a stronger advisor model server-side. These notes list what a rewrite in another language must carry over.

**The tool list.** All tools share one `tools` array, whatever side runs them. The Python original holds `{"type": "web_search_20250305", "name": "web_search", "max_uses": 5}`, then `{"type": "advisor_20260301", "name": "advisor", "model": "claude-opus-5-6"}`, then a custom `run_bash` tool defined by `name`, `description` and `input_schema`. The executor may use all three within a turn, and advice can shape its next tool choice.

**Two endings for an unfinished consultation.** Port both branches. `stop_reason: "pause_turn"` arrives with a resultless `server_tool_use` block when no client `tool_use` awaits an answer in that turn, and resuming runs the advisor. `stop_reason: "tool_use"` arrives when `run_bash` was called as well. In that case the advisor runs at the start of the following request, once your `tool_result` blocks are sent.

**The preflight estimate.** Counting tokens yields only the executor's first-iteration input, so the service counts a second time for a rough advisor figure:

```python
estimate = client.beta.messages.count_tokens(
    model="claude-opus-5-6",
    messages=messages,
)
```

Only the spelling changes elsewhere. TypeScript uses `client.beta.messages.countTokens()`. Go and C# share `client.Beta.Messages.CountTokens()`. Java chains `client.beta().messages().countTokens()`, and Rust chains `client.beta().messages().count_tokens()`. PHP writes `$client->beta->messages->countTokens()`. For a check without an SDK, run `ant beta:messages count-tokens` or send `POST /v1/messages/count_tokens`.